# Typography in Small Business plugin artifacts

The artifact style guide of Anthropic's Small Business plugin governs the HTML pages that the plugin's skills build. It gives each of three font tokens a separate job.

The display face, `--font-display`, is reserved for page titles and section headers. It is set at weight 600 with `text-wrap: balance` and is never used for body copy. The body face, `--font-body`, covers everything read as prose. The monospaced face, `--font-mono`, belongs to every number that sits in a column, whether currency, counts, or dates in a table, and it is paired with `font-variant-numeric: tabular-nums`.

Sizes come from a fixed scale of seven steps, and pages are expected to stay on it:

```css
--text-xs: 0.75rem;   --text-sm: 0.875rem;  --text-base: 1rem;
--text-lg: 1.125rem;  --text-xl: 1.375rem;  --text-2xl: 1.75rem;
--text-3xl: 2.25rem;  /* the one big number on a dashboard, sparingly */
```

Two components show these rules at work. The stat tile, `.stat-tile`, presents the one number that matters at large size. Its `.stat-figure` combines `--font-mono`, `--text-3xl` and `tabular-nums`, which is the use that the top of the scale is meant for. Beneath the figure sit a `.stat-label` and a plain-English `.stat-context` line. According to the guide, that context line makes the tile useful, since "a number alone is not an answer."

The table is the second case. Its numeric cells carry `class="num"` and are right-aligned in `--font-mono`. Rows are separated by hairline dividers instead of a heavy grid, and the table is placed inside `.table-scroll` to cope with width.